Adding a removed install back too early can block a certificate authority (CA) replacement on a Claude Enterprise MCP tunnel, because its new CA takes the room that the procedure needs under the two-CA limit. Re-add it only after the final step, unless the remaining CA doesn't need replacing, in which case re-add it at once and you're done. Either way, don't reuse a revoked CA. The install to remove is the one with the expired or earliest-expiring CA, after its added hosts are removed.